**Q: I'm drafting my first protocol and staring at a blank conflict-of-interest paragraph. What wording does the template in Anthropic's healthcare repo suggest?**

The FDA-Clinical-Protocol-Template.md file in anthropics/healthcare offers example text that you can customize. It opens: "The independence of this study from any actual or perceived influence, such as by the pharmaceutical industry, is critical." It then treats two cases. Any actual conflict of interest of persons with a role in the design, conduct, analysis, publication or any aspect of the trial will be disclosed and managed. Persons with a perceived conflict will be required to have it managed in a way appropriate to their participation in the design and conduct of the trial. You may keep this wording as written, tailor it, or delete it if it doesn't fit your protocol.